Eighteen tools make up the list for the Claude marketplace plugin that retrieves data from HighQ files, folders and iSheets. For files there are `list_files`, `get_file_text` and `get_file_metadata`, and for folders there is `list_folders`. Searching is covered in part by `search_content`, and `list_favourites` is on the list as well. The plugin offering these tools is HighQ.